The user's computer is where the one component listed for the SmartBear plugin runs. In the Claude marketplace on claude.com, the plugin, which connects Claude to SmartBear tools, shows a single included item, and that item is a connector labeled "Runs on your computer". The name of this connector is Smartbear.